Sixty to 90 minutes is the length of a typical guided self-evaluation session for an engineer at Jamf, Nick Benyo told Anthropic. The engineer watches a checklist mark progress and leaves with a summary report containing a level assessment and development plan. A separate file is also produced, which can be reviewed and pasted back into the team's original performance review spreadsheet. These sessions are run by a skill that Jamf's engineering team built in Claude Cowork.